**Q: I deployed managed settings for Claude Code, but `/status` doesn't mention my source anywhere, not even as skipped. Where do I start?**

On Claude Code v2.1.242 or later, when no `/status` line names a source you deployed, check the source itself. For a managed settings file or MDM policy, verify two things: that it sits at the correct location for the operating system, and that it contains a policy key. The file locations are:

- macOS: `/Library/Application Support/ClaudeCode/managed-settings.json`
- Linux and WSL: `/etc/claude-code/managed-settings.json`
- Windows: `C:\Program Files\ClaudeCode\managed-settings.json`

For server-managed settings, run `claude doctor` in a shell on the developer's machine. On v2.1.248 or later it shows the outcome of the fetch.